**Sizing exercise: a 20,000-token budget for a Claude Opus 4.5 tool loop**

A developer has an agent on Claude Opus 4.5 with `max_tokens` set to 16,000. The agent uses extended thinking, the deprecated Claude API mode with a fixed `budget_tokens` value, and the developer wants a budget of 20,000. Whether that is valid depends on interleaving, which is thinking between tool calls.

**Without interleaving.** The budget must be at least 1,024 and strictly less than `max_tokens`. A value of 20,000 returns a 400 error, and so does exactly 16,000. The valid range is 1,024 to 15,999.

**With interleaving.** Under extended thinking, Claude Opus 4.5 thinks between tool calls only when the request uses the `interleaved-thinking-2025-05-14` beta. The budget then covers all thinking blocks in one assistant turn, so it can be larger than `max_tokens`. The upper limit is the model's context window, and a larger value returns a 400 error. The 20,000-token budget is compared with that window instead of with 16,000.

A plain Python check captures the rules:

```python
def check_budget(budget_tokens, max_tokens, context_window, interleaved):
    if budget_tokens < 1024:
        raise ValueError("budget_tokens must be at least 1024")
    if interleaved:
        if budget_tokens > context_window:
            raise ValueError("budget_tokens exceeds the context window")
    elif budget_tokens >= max_tokens:
        raise ValueError("budget_tokens must be less than max_tokens")
```

The same beta interleaves on Claude Haiku 4.5, Claude Sonnet 4.5, Claude Opus 4.1, Claude Opus 4 and Claude Sonnet 4. On Claude Sonnet 4.6 it interleaves as well, but that use is deprecated in favor of adaptive thinking.

Passing the check doesn't mean that Opus 4.5 will use 20,000 thinking tokens. The budget isn't enforced: actual use can fall short of it or go over it. The hard limit is `max_tokens`.